Files that an ignore file once kept hidden may turn up after an update to Claude Code 2.1.334, Anthropic's terminal coding tool. The cause is that, in some sessions, fewer ignore files are applied than before, so less is filtered out. Not every session is affected. The component whose behavior changed is the Grep tool.